A bootcamp instructor named Rosa wrote a setup handout for her students. One step read, "The dark color scheme is already selected, so just continue." This term, students installing Claude Code said the screen did not match her handout.

The default selection moved. Claude Code 2.1.326, released November 16, 2026, changed first-run setup to preselect the "Auto (match terminal)" theme instead of Dark mode. A student who accepts the preselected entry on that version gets the theme that matches their terminal. Rosa should rewrite the step to say that "Auto (match terminal)" is the preselected choice, and that anyone who prefers Dark mode needs to pick it rather than simply accepting the default. The change concerned the preselection in first-run setup, the screens shown when Claude Code is started for the first time.